A brewery's label-copy generator has no guard on its "Remove project" button. The developer tried it once during a batch, got an error, and concluded that the server protects unfinished work.

That protection isn't dependable. In Claude Managed Agents (beta), while a dynamic workflow run (a batch of many-piece work) is open, the server might refuse an archive or delete with a 400. It might equally accept the request and end the run. Send neither while you still want the run's work.

The two accepted cases leave different traces. An accepted archive ends each run still open with `result.type: "stopped"`. After an accepted delete, no `workflow_run` event reports the end of the session's runs, so the app shouldn't wait for one.

A safer button asks the agent to stop its runs, or waits for each `workflow_run.status_ended`, and sends the request when the session is `idle`.